When a tool demands a key, or a server has no identity provider to rely on, the credential for calling Claude is a Developer API key. You generate this secret in the Claude Console, and it travels with each request. If the goal is managing an organization instead of calling Claude, the matching credential is the other kind, an Admin API key. Before creating either one, check whether a key is needed at all, since keyless authentication methods exist on Claude Platform too.